The "+" button in Claude sits in the lower left corner of the chat box and starts a file upload. Clicking it opens a menu in which "Add files or photos" is the option to select. After that, the user chooses one or more files from the device and clicks "Open", which attaches them to the chat.